It is tempting to look for a token field on the agent when connecting Claude Managed Agents to GitHub, but `client.beta.agents.create` only declares the GitHub MCP server, with no auth. Credentials arrive when the session starts, and there are two of them. A token for cloning the repository covers git access and does nothing to authenticate the MCP server. An OAuth credential stored in a vault authenticates the MCP server. In the Python SDK's `client.beta.sessions.create`, the first is the `authorization_token` of the `github_repository` resource, and the vault holding the second is listed in `vault_ids`.